While testing a travel-planning agent, a developer notices something uneven. Shell commands run straight away, and so do calls to the app's own fare calculator, but every call to a connected booking server stops and waits. No approval rules were configured anywhere.

The defaults in the Claude Managed Agents API (beta) explain the pattern. A permission policy controls which tool calls can run, and each kind of tool has a default. The agent toolset and custom tools default to `always_allow`, so their calls run without a check. MCP toolsets, which hold the tools of a connected MCP server, default to `always_ask`, so each call waits for your approval.

To change this, set `default_config.permission_policy` on the `agent_toolset_20260401` entry or the `mcp_toolset` entry in the agent's `tools`. Amazon Bedrock differs: there, agent and MCP toolsets sent without a policy get `auto`, or `always_ask` where `auto` isn't available.